**Our deploy template exports `ANTHROPIC_AUTH_TOKEN=""` as a harmless placeholder. Reviewer flagged it. Why?**

Your reviewer is right: the placeholder isn't harmless. The Anthropic SDK chooses among credential sources by precedence, and a variable exported with an empty string can win its precedence slot. Authentication then fails with an empty credential, which can block a setup such as Workload Identity Federation that would otherwise supply the token. Assigning `VAR=""` is therefore not a reliable way to turn off a credential environment variable. Drop the export from the template, or remove the variable with `unset VAR`:

```bash
unset ANTHROPIC_AUTH_TOKEN
```